To display who wrote what during a session, a Zoom Video SDK for Web app reads `payload.sender.name` and `payload.message` in a `chat-on-message` listener registered on the client. Outgoing text follows one of two paths in the Zoom plugin's video-sdk/web skill: a message for a single participant goes through `sendToUser(userId, text)`, and a message for all participants goes through `send(text)`. Both sending methods belong to the chat client, obtained with `client.getChatClient()`.

```javascript
const chatClient = client.getChatClient();
await chatClient.sendToUser(userId, 'Private message');
await chatClient.send('Hello, everyone!');
```